When Claude is linked to a company's other systems, three things shape what it can reach. An admin decides which connectors are approved for the whole organization. Permissions are then set by admins for each tool. Finally, whatever permissions a user already holds in the underlying system are respected by the connector, according to Anthropic. These rules together form connector governance in Claude Enterprise.